**Decision guide: which unit to use when quoting Claude API savings**

In a Claude API cost optimization, each applicable lever (caching, batching, effort, model choice and so on) gets a savings ceiling, the upper bound on what it could save. The ceilings are worked out before any code changes, so that the shortlist can be put in order. The unit depends on the evidence, because a reader must be able to tell an estimate from a measurement.

| Evidence in hand | How to state each ceiling |
|---|---|
| Usage and cost reports | A dollar range, labeled `measured` |
| App-side `usage` logs, or only a reported bill total | A percentage of the current bill, with dollars only in a parenthetical such as "(~ $Y at your reported $X/mo)" |
| Neither, only a read of the code | Relative buckets ("largest / medium / small") or an order-of-magnitude band |

**If you have the reports,** quote dollars as a range and attach the label.

**If you have logs or a bill total,** lead with the percentage. It is the figure being claimed, and the dollar value is just that percentage applied to the total the team reported.

**If you have only the code,** give no specific figures. A statement that caching is the largest lever and tool trimming is a small one is as precise as the evidence allows.

Whichever row applies, the size comes from combining the spend components, measured or estimated, with the measured expectations quantified on Anthropic's Cost Optimization page. Any per-model figure should come from a fetched copy of that page. When the fetch failed, the ceiling is carried as a relative bucket.